Autocomplete offers nothing useful to a developer at a dental supply distributor, who is searching the Python SDK's tagging calls for one that returns every claude.ai project so each can get a branch code.

The Admin API's project tag endpoints, in beta for eligible Claude Enterprise organizations, set and read labels such as `cost_code` on a project, but they don't list projects. The caller arrives with the project ID in hand, and how to get it depends on the kind of project.

For a project in the new projects experience, the ID starts with `chan_` and can be copied out of the project's claude.ai URL. For a classic project, which bundles chats, the ID starts with `claude_proj_`, and the URL is no help because it shows a different ID. Classic IDs come from a CSV export in claude.ai, the Analytics API, or the Compliance API.